The vaults for a Claude Managed Agents (beta) session, the resources that hold credentials, have to be chosen when the session is created. An update cannot change the selection afterward: if a request to UpdateSession at `POST /v1/sessions/{session_id}` includes the vault field, it is rejected. Pass the IDs up front instead, in the `vault_ids` field of the `POST /v1/sessions` request.